**Setting up the prompt and tools for the latency eval**

An agent loop running the Claude Cookbooks latency eval needs a system prompt and eight tools: five lookups and three recorders, the recorders being the tools that finish a task. To tell which recorder belongs to a task's type, the loop consults `RECORDERS`; to test whether a tool name is a recorder, it calls `is_terminal(name)`. The prompt can have `NO_COMMENTARY` appended on request, and the tool list comes ready to pass as `tools`. Two `desk_agent` functions supply them:

```python
tool_specs(*, big_pages=False)
system_prompt(*, no_commentary=False)
```